Gareth, an accountant on an aging office PC, has emailed IT twice asking them to "approve" Claude so that he can search old client threads. His setup screen says "This Outlook client doesn't support Microsoft Graph sign-in".

Approval from an administrator will not help here. In Claude for Outlook, this message means that the Outlook client itself cannot use triage, search, or free/busy lookups. To get those features, Gareth has two options: update Outlook to a current Microsoft 365 subscription version, or use Outlook on the web.

His current client is still partly usable. Reading and drafting on the open email work if he selects "Continue without mailbox access". The exception is an organization that requires a sensitivity label check. Such a check cannot run on this client, so Gareth would need to update Outlook or move to the web for that email too.